**Correcting a team note about beta namespaces**

*Our internal wiki says anything involving Agent Skills or reusing a container in Go has to go through `client.Beta.Messages.New`. I'm cleaning the page up. True or not?*

Not true for the `Container` field. Both of its variants in the Anthropic Go SDK are non-beta: `OfContainers`, which loads Agent Skills, and `OfString`, which passes back a bare container id. Each one fits in an ordinary `anthropic.MessageNewParams` sent through `client.Messages.New`:

```go
response, err := client.Messages.New(ctx, anthropic.MessageNewParams{
    Model:     "claude-opus-5-6",
    MaxTokens: 16000,
    Container: anthropic.MessageCreateParamsContainerUnion{
        OfContainers: &anthropic.ContainerParams{Skills: skills},
    },
    Tools: []anthropic.ToolUnionParam{
        {OfCodeExecutionTool20260521: &anthropic.CodeExecutionTool20260521Param{}},
    },
    Messages: messages,
})
```

The `CodeExecutionTool20260521Param` tool is non-beta as well. Keep one rule on the wiki page: skills still need a code execution tool in the request.